**Q: I opened the Customer Support plugin from Anthropic's knowledge-work-plugins repo and I keep seeing words with two tildes in front, like `~~support platform`. Is that a typo, or does it mean something?**

It's deliberate. Files in the Customer Support plugin use the form `~~category` as a placeholder for whatever tool the user connects in that category. The text after the two tildes names a kind of tool instead of a particular product. So `~~support platform` might mean Intercom, Zendesk, or any other support tool with an MCP server. When you meet one of these placeholders in a plugin file, read it as "the tool of this type that I have connected." The plugin's `CONNECTORS.md` file, in the anthropics/knowledge-work-plugins repository on GitHub, explains this convention.